**Turning on Claude web search at launch**

Claude's web search took two steps to start using when Anthropic launched it on March 20, 2025. A user first toggled on web search in their profile settings, then began a conversation with Claude 3.7 Sonnet. From there, Claude 3.7 Sonnet would search the web to inform its response when a search was applicable.